For discussions and support while working with one of Anthropic's quickstart projects for the Claude API, the suggested place to join is the Anthropic Discord community, reached through anthropic.com/discord. When additional help is needed, users are directed to support.anthropic.com, which hosts the Anthropic support documentation. Both pointers appear in the README of the anthropics/claude-quickstarts repository, known as Claude Quickstarts.